Months after a construction supplier added a second machine for Claude's quoting tools, some tool calls begin to fail while others succeed. Nobody has touched the second machine since the day it went live.

An expired certificate copy fits the symptom. With an MCP tunnel on several Docker Compose hosts in Claude Enterprise, added hosts use the server certificate of the first host, the one set up first. When setup issues that certificate, only the first host renews it, about every 60 days. The copy on an added host stays as it was, and requests fail when it expires. A request can arrive at either host, so only some calls would hit the stale copy.

The supplier's developer copies each new certificate, `data/tls.crt` and `data/tls.key`, to the added hosts after every renewal. She also sets an alert on each host's certificate expiry date.